**Nightly job submits message batches on Claude Platform on AWS; an ops role needs to stop and clean them up. Which permissions split that way?**

Batch processing has five IAM actions under the `aws-external-anthropic` prefix, so the split is straightforward:

- `CreateBatchInference` authorizes `POST /v1/messages/batches`.
- `GetBatchInference` authorizes reading a batch and downloading its results.
- `ListBatchInferences` (note the plural) authorizes `GET /v1/messages/batches`.
- `CancelBatchInference` authorizes `POST /v1/messages/batches/{id}/cancel`.
- `DeleteBatchInference` authorizes `DELETE /v1/messages/batches/{id}`.

Give the nightly job `CreateBatchInference`, plus `GetBatchInference` if it collects output. The ops role needs `CancelBatchInference` to stop batches and `DeleteBatchInference` to remove them, and `ListBatchInferences` lets it find them.